The lapsed-attestation query is the shortest of Anthropic's five sample attestation rules for Security posture. It matches Compliance API Activity Feed activities, stored in a security information and event management (SIEM) system, for attestations that ended automatically:

```sql
type == "org_security_control_attestation_updated"
AND action == "lapsed"
```

Each match names a security control, and that control is the one to review. A `lapsed` activity can come late. The query is in no particular query language.